**`/plan open` in Claude Code**

`/plan open` brings up the plan for the current Claude Code session, either in the sidebar or in your editor. Run it in a local terminal session:

```
/plan open
```

One side effect depends on where the plan appears. When `/plan open` uses your editor, Claude Code turns on plan mode as well, so you end up with the plan open and plan mode active.